Two events end an upstream request early in the MCP (Model Context Protocol) TypeScript SDK v2 example of Anthropic's mcp-builder skill: the client cancelling the tool call, and 30 seconds passing. Both are merged into the single signal that `fetch` accepts:

```typescript
// Aborts when the client cancels the call, or after 30 seconds
signal: AbortSignal.any([signal, AbortSignal.timeout(30_000)])
```

The time limit is supplied by `AbortSignal.timeout(30_000)`. The cancellation half is the `signal` parameter of the request helper, which the tool handlers fill with `ctx.mcpReq.signal` from their context argument.